**Wrapping the session stream for tests: which methods do I need to cover?**

*I'm putting the Claude Managed Agents event stream behind a small interface in my Go project so I can fake it.*

Four methods drive the SSE (server-sent events) stream that `client.Beta.Sessions.Events.StreamEvents` returns in the Go SDK's beta API. `Next()` advances to the next event and serves as the loop condition. `Current()` hands you that event. `Err()` is checked after the loop finishes and reports any error. `Close()` gets deferred immediately after you open the stream.

```go
stream := client.Beta.Sessions.Events.StreamEvents(ctx, session.ID, anthropic.BetaSessionEventStreamParams{})
defer stream.Close()

for stream.Next() {
    current := stream.Current()
    fmt.Println(current.ID)
}
if err := stream.Err(); err != nil {
    panic(err)
}
```

With the real stream, open it before sending the user message, because it carries only events that happen after it opens.